**The Monorepo Root CLAUDE.md template**

Monorepo Root is one of the complete CLAUDE.md templates in the claude-md-improver skill of Anthropic's claude-md-management plugin. After the monorepo name and description, it has a Packages table with Package, Description and Path columns, a Commands table, and a Cross-Package Patterns section for shared patterns and generation or sync patterns.

```markdown
# <Monorepo Name>

<Description>

## Packages

| Package | Description | Path |
|---|---|---|
| `<name>` | <purpose> | `<path>` |

## Commands

| Command | Description |
|---|---|
| `<command>` | <description> |

## Cross-Package Patterns

- <shared pattern>
- <generation/sync pattern>
```